An auction house upgraded its lot-description writer from Claude Sonnet 4.6 to Claude Sonnet 5.6. The developer judged the move by counting error responses, found none, and concluded that the requests behave as before. They have never mentioned reasoning at all.

Counting errors misses this change. On Claude Sonnet 4.6, Sonnet 4.5, Sonnet 4 and Haiku 4.5, a Messages API request that omits the `thinking` field (`Thinking` in C# and Go) runs without thinking. The same request on Claude Sonnet 5.6 runs with thinking and returns no error.

That thinking takes time, is billed as output and counts toward `max_tokens`. A Claude Sonnet 5.6 response can also start with `thinking` blocks, which breaks code that reads `content[0].text`. The developer should start at `low` effort through `output_config.effort`, raise `max_tokens`, and read content blocks by their `type`.